**Replacing a wish list of hosts with real rules**

A podcast hosting company keeps a shared spreadsheet titled "sites Claude should and shouldn't touch." Nothing enforces it, and the developer who maintains it wants those rows to take effect and to be managed from code.

Domain entries in a Claude Tag Bundle fit this job. A domain entry is a host-level rule for Claude's network traffic: it names one or more hosts, and it either allows or blocks Claude's requests to them. A "should" row becomes an entry with the `allow` action, and a "shouldn't" row becomes one with `block`.

The entries are managed through the Claude Tag API, which is in beta under the header `experimental-claude-tag-2026-10-21`. Only Claude Enterprise organizations can use it, so the developer confirms the company's organization type first. A block entry also doesn't stop every way of reaching a host, such as opening a page with Claude's fetch tool.